**Tracking local capture and video size in a Zoom Video SDK web app**

Whether the user's own video capture has started, stopped or failed is reported to a Zoom Video SDK for Web app as a `state` of `'Started'`, `'Stopped'` or `'Failed'`, and the event that carries it is `video-capturing-change`. A change in video size is reported separately, through a payload holding `width`, `height` and `type`. The Zoom plugin's guide, in Anthropic's knowledge-work-plugins repository, lists that size notification as `video-dimension-change`.

```javascript
client.on('video-capturing-change', (payload) => {
  const { state } = payload;
});

client.on('video-dimension-change', (payload) => {
  const { width, height, type } = payload;
});
```